A maintenance planner's plant has no live link between its maintenance software and Claude. He asks whether a defect investigation can still check for a connection to recent repairs.

It can. The `inspection-to-capa` skill in the Claude for Manufacturing plugin treats the lack of a live CMMS (maintenance system) connector, whether Limble or any other, as minor. Maintenance history arrives in the same scheduled export as everything else, and the maintenance-correlation check runs on it unchanged.

Freshness is what changes. The skill tells Claude to name maintenance explicitly as an export-sourced input in the evidence appendix rather than letting it read as live. A repair logged after the last export will not be on the timeline at all, so a bearing swap his team recorded since then would be missing from the analysis.